**New here: how does my app learn which Claude agent and environment to use after Terraform builds them? Does Terraform launch the session too?**

Terraform stops short of sessions. The Anthropic Terraform provider (beta) defines Claude Managed Agents resources such as agents and environments, while sessions are started by your application, or by a deployment (`anthropic_beta_deployment`) running on its schedule.

The handoff happens through outputs of the `id` attributes. For an agent resource named `assistant` and an environment named `dev`:

```hcl
output "agent_id" { value = anthropic_beta_agent.assistant.id }
output "environment_id" { value = anthropic_beta_environment.dev.id }
```

Give those two values to the application that starts sessions, and output any other ID a session needs in the same way.